The term Admin API keys and tokens covers the credential that a program presents when it manages a Claude organization, and obtaining one comes before using any admin API. It applies to both organization types. A Console Admin API key manages a whole Claude Console organization and can be created only by an admin. An Enterprise Admin API key manages a Claude Enterprise organization through whichever APIs its scopes cover.